A program that parses Claude's output works more easily with a bare JSON object than with JSON that follows introductory text. For the Claude 3 and 3.5 models of mid-2024, beginning the response on Claude's behalf with `{` removed that preamble, so the reply went straight into the object and came out shorter. The technique of writing the first part of the response in advance is called prefilling. The evaluation set of the Claude Cookbook RAG (retrieval augmented generation) guide, published July 2, 2024, includes a question about it.